**Keeping tokens out of what tools return**

Neither a tool result nor a tool description may contain a token when an MCP server serves agents from a self-hosted Claude Managed Agents deployment. The server's other duty toward tokens comes at the start of each request: it acts only after checking who issued the token, whether it has expired, and what scope and audience it carries. For tokens obtained through workload authorization grants, the server makes that check by verifying or introspecting the token.